**Keeping Claude requests on Bedrock within one geography**

Traffic to Claude on Amazon Bedrock (`bedrock-runtime`) can be confined to a named geography instead of being routed dynamically for availability. The switch is a prefix swap in the model ID: `global.anthropic.claude-opus-5-6` becomes `us.anthropic.claude-opus-5-6`. Before swapping, check that the chosen model accepts the prefix, since it must be one that the specific model takes. Prefixes are named for their geography, and an ID that starts with `us.` or another such prefix uses what Bedrock calls a regional endpoint (CRIS).